**SEP-1036 capability declaration**

SEP-1036, the Model Context Protocol (MCP) proposal for URL mode elicitation (created 2025-07-22, Final), made a breaking change to the elicitation capability, through which servers gather information from users. Clients must specify which elicitation modes they support. A client that supports both form mode and URL mode declares:

```json
{
  "capabilities": {
    "elicitation": {
      "form": {},
      "url": {}
    }
  }
}
```

Before this proposal, clients declared only `"elicitation": {}`, with no mode. The proposal preserves the design as accepted, and the current MCP specification governs present requirements.